Each call that a reporting script makes for Claude Enterprise engagement, adoption, or cost data should state an API version. That includes the follow-up calls that fetch later pages of a cost or usage report, since the rule covers every request. The Claude Enterprise Analytics API takes the version from an HTTP header, set to one of the available API versions, and that header is `anthropic-version`.